A company can't decide alone to give its Claude customers safety data storage in a bucket that it or they hold, because Anthropic must approve the company first. The question goes to the company's Anthropic account team, or to the Anthropic sales team when no account team exists. Any company still lacking approval to use the feature itself applies for that beforehand. These conditions govern who can offer Enterprise Frontier Safeguards (EFS) to customers, which is in beta.